**`tunnel.id` and `TUNNEL_ID`: editing them is only the start**

`tunnel.id` (Helm values) and `TUNNEL_ID` (Docker Compose `.env`) hold the ID of a Claude Enterprise MCP tunnel. Where setup issues the server certificate, changing either one doesn't finish the fix. You also remove the stored domain and run setup again, even though the domain was right. That run needs a valid setup token only if you got one for the correct tunnel. The exception is a Docker Compose install where only an added host is wrong, which skips both steps.